A Claude Code background session that stays in the list after you try to delete it may have been refused. Deletion, whether by `Ctrl+X` twice in agent view (`claude agents`, research preview) or by `claude rm`, doesn't always go through. When the cause lies in the session's git worktree, the separate checkout it edits in, Claude Code shows a message, and the right step is to do what it says. One possible cause is commits in that worktree that were never pushed; pushing them before the deletion is how you keep them.